Some publishers give their MCP servers version strings that semantic versioning cannot parse, for example the dates `2025.06.18` or `2025-06-18`. When two such strings are compared, semantic rules do not apply to either one, so the time of publication decides the order. This is the published timestamp rule among the MCP Registry's recommendations for aggregators, the services that gather its listings, and it carries SHOULD strength. It sits third in a list that opens with treating any version marked "latest" as later. Breaking changes or data resets may still occur while the registry is in preview.